Replying to a marketing message from Anthropic is not a way to reach a person at the company. Such a reply goes to an inbox that is not monitored, since the sending address is meant for outgoing mail alone. This outbound-only arrangement applies to the official email addresses that Anthropic uses for marketing communications, all of which end in anthropic.com or claude.com.